**I thought Claude Code waits until the prompt cache has already expired and then summarizes an idle conversation. Is that how the timing works?**

No, the order is the reverse. Claude Code's idle compaction in the terminal runs ahead of the expiry. The prompt cache expires after one hour, and Claude Code compacts (summarizes) the conversation after about 54 minutes idle, just before that point. Size is the other condition: the conversation has to be 200K tokens or more, a minimum that `CLAUDE_CODE_IDLE_COMPACT_MIN_TOKENS` can move in Claude Code 2.1.290 or later. Acting before the cache runs out means your next message doesn't have to reprocess all of the conversation.